The Manatal plugin for Claude includes a set of tools for candidate records. `create_candidate` and `get_candidate` create and retrieve a candidate. `add_candidate_education` and `add_candidate_experience` add education and experience entries, while `list_candidate_educations` and `list_candidate_experiences` list them. `add_candidate_to_job` adds a candidate to a job, and `list_candidate_tags` lists a candidate's tags.